**Am I right that in Claude Managed Agents I can configure things once and reuse that setup for lots of runs?**

Yes. You define an agent (the model, prompt, tools, and guardrails) and an environment (the execution context, including the sandbox container) one time, then run many sessions against that same configuration as your workload grows.

Each run is a session. It pairs an agent with an environment and receives its own isolated sandbox instance. A session's full event history, sandbox state, and outputs are persisted server-side. That persistence is what allows long-running work to pause, resume cleanly, and be traced step by step after the fact.